# Reference card: request and response differences between the two marketplace validators

The Plugins API for Claude Enterprise organizations checks plugin marketplace content through two `POST` endpoints under `/v1/organizations/plugin_marketplaces/`. Their inputs differ, and so do two report fields that describe what was read.

| | `validate_repository` | `validate_archive` |
| --- | --- | --- |
| Body | JSON | `multipart/form-data` |
| Required input | `repository_url`, the `https://` URL of a public github.com repository | `archive`, a file part with a file name |
| Other input | Optional `ref`: branch name or full 40-character commit SHA | None; other form fields are refused |
| `ref` in the report | Branch name read; `null` for a SHA, or when no branch was named and the default was read | `null` |
| `commit_sha` in the report | The validated commit | For a Git host's download, the commit in the ZIP comment field, if any; unverified |

Omitting `ref` from the request, or sending `null`, validates whichever branch a synchronization would read, which is usually the repository's default branch.

An archive is a `.zip` of the marketplace directory no larger than 32 MB, compressed with DEFLATE or STORE only, with its contents at the root or in a single enclosing folder.

The Python SDK calls, for a `client` created with `anthropic.Anthropic()`:

```python
client.organization.plugin_marketplaces.validate_repository(
    repository_url="https://github.com/example-org/claude-plugins",
    ref="9fceb02d0ae598e95dc970b74767f19372d61af8",
)

with open("marketplace.zip", "rb") as archive:
    client.organization.plugin_marketplaces.validate_archive(archive=archive)
```

Access rules are shared. The Enterprise Admin API key needs `read:plugins` or `write:plugins`; holding only `read:org_audit` or `read:compliance_org_data` is not enough. Each validation counts as a read for rate limiting, and both endpoints draw on one allowance of 10 validations a minute per organization. Neither leaves a record on the Activity Feed.